**Q: I already know our Claude API calls are slow. What I'm nervous about is fixing it and shipping worse answers. Is there tooling that tries out speedups with quality in mind?**

There is. Run `/claude-api latency-optimize` in Claude Code. The command belongs to the Claude API skill, and it tests changes that shorten your application's wait for the Claude API without lowering output quality. It also measures where the application does its waiting, so you get a diagnosis along with the tested changes.

Timing matters, though. Use latency reduction after you have engineered a prompt that works well without model or prompt constraints. Optimizing for speed too early might prevent you from finding out what top performance looks like for your use case.